Requests like "test me on my cards", "quiz me" or "review my flashcards" have a matching skill in the Studytote plugin for Claude. According to the plugin's listing on claude.com, this skill takes the flashcards that a student has saved and that are due, and it goes through them in a spaced-repetition review. It is listed under the name flashcard-review.